**Code review: shutdown handling in a Python async tool loop**

The change under review runs a Claude agent with async tools on the Messages API. Slow calls get a `tool_result` with `status: "running"` and a later result with the outcome. Claude can call a declared `wait` tool, which the loop holds unanswered until a job finishes.

**Comment 1: the job keeps running.** The cancel handler writes a `failed` result and returns. That result only informs Claude that the call has ended. The test process is untouched, so the handler has to stop it in application code.

**Comment 2: cleanup runs only on cancel.** A failed request or an exception during a wait skips it. Anthropic's example Python loop does this work in a `finally` block, which adds unsent final results to `messages`, halts each running call's work, and closes those calls with `failed` results.

**Comment 3: the response is stored before the hold.** An error mid-hold leaves a `wait` `tool_use` block in `messages` with no result. There are two ways to fix it. Cleanup can answer the block in the same message as the `failed` result, preferably with `A result arrived.` Or the loop can follow Anthropic's example and store a response only once every call in it has a result. Then a held wait call never reaches `messages` and needs no answer at shutdown.

**Comment 4: retries are at the default.** The Python SDK retries a failed request 2 times. A short overload could end this loop during a long test run. Anthropic's example sets the client to 10 retries for that reason.